The `Dockerfile` in the Claude Gateway on Google Cloud example defines the runtime image for the `claude gateway` binary. It is located in `examples/gateway/gcp` in the anthropics/claude-code GitHub repository, next to `setup.sh`, `gateway.yaml.example` and the `terraform/` directory. All of these files are provided as a working example rather than a supported production deployment, and users are meant to adapt them to their own environment.